**I want to launch the Claude Code process myself from the TypeScript Agent SDK. What does my function get, and do I need to write a wrapper class for the process?**

Custom spawning goes through the `spawnClaudeCodeProcess` option. Your spawn function receives `SpawnOptions`:

```typescript
interface SpawnOptions {
  command: string;
  args: string[];
  cwd?: string;
  env: Record<string, string | undefined>;
  signal: AbortSignal;
}
```

The process itself is described by the `SpawnedProcess` interface. A wrapper isn't needed for a `ChildProcess`, because it already satisfies that interface. If you build your own object, it needs a writable `stdin`, a readable `stdout`, a read-only `killed` boolean, a read-only `exitCode` (a number or `null`), and a `kill(signal)` method that returns a boolean. It also needs `on`, `once` and `off` methods for the `"exit"` and `"error"` events.